**Checking which MCP server an agent lists**

Someone who wants the name and address of an MCP server on a Managed Agents agent can retrieve the agent with the Claude API's beta Get Agent endpoint. In the example response, a server named `example-mcp` has the type `url` and points to `https://example-server.modelcontextprotocol.io/sse`:

```json
{"name": "example-mcp", "type": "url", "url": "https://example-server.modelcontextprotocol.io/sse"}
```

That object is an entry in the agent's top-level `mcp_servers` array.